A developer-experience manager is partway through consolidating many small code repositories into a few big ones. Her engineers ask how to organize their AI coding sessions while both kinds exist.

Spotify was in a similar position when Niklas Gustavsson, its Chief Architect and VP of Engineering, spoke with Boris Cherny for Office Hours. Gustavsson said Spotify has a few very large monorepos (big shared repositories) that it is gradually moving towards, but still has thousands of small polyrepos (separate repositories). Describing his Claude Code workflow, he said most of his work happens in the monorepos, so he usually has a few Claude sessions and terminals going there. When he needs to dip into a polyrepo, he opens a more temporary Claude session. That is one engineer's habit during an unfinished move.